`add-ai-protection` is a deprecated skill in the Arcjet plugin on the Claude marketplace. It adds security protection to AI/LLM endpoints and to non-HTTP code paths. The protections named in its description are prompt injection detection, PII (personally identifiable information) blocking and token budget rate limiting. Arcjet's listing tells users to use the `arcjet` skill instead.